# Worked example: a tool call that needs roots (MCP `2026-07-28`)

This trace follows an existing Model Context Protocol (MCP) client and server that still use Roots, the feature by which a client tells a server which directories and files matter. Roots is deprecated as of protocol version `2026-07-28`, so new implementations SHOULD NOT adopt it.

**Step 1: the client calls a tool.** It sends `tools/call` with id 1. A client that supports roots MUST declare the capability on each request, so the call carries this metadata:

```json
{
  "_meta": {
    "io.modelcontextprotocol/clientCapabilities": {
      "roots": {}
    }
  }
}
```

**Step 2: the server asks for roots.** While processing the call, the server needs to know where the project lives. It replies with an `InputRequiredResult`, a result that asks the client for more input. Its `inputRequests` holds this request:

```json
{
  "method": "roots/list"
}
```

**Step 3: the client prepares its result.** The user has one project open, so the list has one entry:

```json
{
  "roots": [
    {
      "uri": "file:///home/user/projects/myproject",
      "name": "My Project"
    }
  ]
}
```

**Step 4: the client retries.** It sends `tools/call` a second time, now with id 2. The roots result travels inside `inputResponses` on this retried request, and `requestState` goes with it. The retry is also a request, so it declares the `roots` capability again.

The whole exchange consists of three messages: the first `tools/call`, the `InputRequiredResult`, and the second `tools/call`.